Automatic, manual, and information-only are the three kinds into which claude.ai Security posture sorts its controls, each control being a single recommended setting or practice. Apart from its kind, a control can carry a value for what is set now and a value for what is recommended. The identifier for the value now in place is `current_value`. The recommended value goes by `desired_state`.